**Scope of the preserved-thinking enforcement field**

The preserved-thinking enforcement field, which takes `drop_block` (lose the reasoning after an edit) or `error` (fail the request), acts on one Claude API request at a time. It applies to models that bind thinking blocks to their conversation, including Claude Fable 5.1 and Claude Mythos 5.1. A developer can therefore set it on individual replayed test requests and read the outcome while the rest of production traffic is untouched. The same scope carries a warning: any production request given the field is enforced too, so it stays out of production code until history edits are fixed.